Rebranding a bakery chain's website, content manager Jonas needs an old product name swapped for a new one throughout a page where it appears many times. His agent uses the `edit` tool from the `agent_toolset_20260401` toolset in Anthropic's beta Managed Agents API, which performs a string replacement in a named file.

The input takes `file_path` (the file to edit), `old_string` (the substring to find and replace) and `new_string` (the replacement text). By default, `old_string` must occur exactly once. Since Jonas's name repeats, the call needs the optional boolean `replace_all`:

```json
{
  "file_path": "menu.html",
  "old_string": "Morning Loaf",
  "new_string": "Sunrise Loaf",
  "replace_all": true
}
```

With `replace_all` true, every occurrence is replaced instead of a unique match being required.